A QA lead, Fatima, is writing a test plan for an agent whose model calls should stay in the US. Her draft checks the setting once, when the agent is created, and she wonders whether she needs her own monitoring script for everything after that.

Claude Managed Agents (beta header `managed-agents-2026-04-01`) already checks it repeatedly. The `inference_geo` pin in the agent's `model` config, which fixes the geography serving its model requests, is validated against the workspace's residency policy at three points:

1. When the agent is saved.
2. When a session is created from the agent.
3. On every turn that session serves.

Her plan should therefore expect a possible failure at any of these moments, including partway through a conversation, if the pinned geography is not in the workspace's `allowed_inference_geos`.